pg-aiguide is a plugin in the Claude marketplace, listed at claude.com/marketplace/plugins/pg-aiguide. It gives an agent skills and documentation for Postgres, the database also known as PostgreSQL. According to its listing, pg-aiguide "Helps AI coding tools generate better PostgreSQL code." The listing page offers an "Add to Claude" link for adding the plugin.